**Worked example: checking a dinner plan against the Instacart plugin's listing**

Suppose someone has a recipe for tonight's dinner and wants to know whether the Instacart plugin from the Claude marketplace fits the job. The way to decide is to compare each part of the plan with what the listing says.

*"I need a store close to me."* Finding nearby stores is one of the uses the Instacart listing names, so this part matches.

*"I want to know whether the ingredients can be had."* Checking product availability is also a use the listing states.

*"I'd like the recipe to become a delivery."* The listing says the plugin turns meal ideas and recipes into delivered groceries. A finished recipe qualifies, and so would a looser idea for a meal.

*"Will it arrive soon?"* The listing describes Instacart as "Groceries and more delivered as fast as 30 minutes." Thirty minutes is the fastest figure the listing offers, so the person should not read it as a fixed time for this particular order.

*"What does the plugin bring to Claude?"* It provides two tools, named `search_products` and `cart`.

Three parts of the plan line up directly with uses the listing names, and the timing question is answered only by the listing's "as fast as" wording. To go ahead, the person would use the "Add to Claude" link on Instacart's marketplace page, which opens in a new tab.